CLAUDE.md in anthropics/anthropic-sdk-csharp, the official C# SDK for the Claude API, says bugs that originate upstream are worth flagging as such even when a local patch lands first. It names two upstream origins. The OpenAPI spec is implicated when the SDK's generated types can't deserialize or validate a real API response, for example a missing "required" field, an unknown enum member or a nullability mismatch. The generator is implicated when generated infrastructure breaks, such as retries, SSE (server-sent events) parsing, serialization or disposal, and a fix there fixes every SDK.